An attorney can narrow an IP conflict that was flagged too broadly, whereas a missed one may not be reversible. Examples of the missed kind include a mark going generic after no cease-and-desist went out, a statute of limitations running on an unpursued claim, and a copied work left up on a site. For this reason Claude is directed to err toward over-calling, the "two-way door", over under-calling, the "one-way door". The reasoning belongs to infringement-triage, a skill in Anthropic's ip-legal plugin in claude-for-legal.